A cooking instructor wanted only the three wordy paragraphs in the middle of her video script tightened, with the original version left untouched. Requests like hers were where Descript's older AI features broke down. Descript, the video editor driven by text, had hard-coded pipelines for specific tasks. "Edit for clarity" would chunk a script, send it to a large language model (LLM), and batch-apply the cuts. The rigid orchestration could not accommodate a variation such as targeting only a few paragraphs or putting the edits in a new composition instead of changing the original. Rachel Bloch Mellon, Descript's Head of AI Engineering, described the limit: "Sometimes users would want something that was a little bit different, and even with an open prompt box, it just wasn't going to work." Descript went on to build Underlord as a fully agentic system.